A telecom's data engineer put a uniqueness constraint on project name in the table that stores monthly Claude cost. This month's load breaks: after names are attached, "Network planning" occurs twice.

One cause to check is an upgrade. When a claude.ai project has been upgraded to the new projects experience, Usage and Cost Analytics API reports can list it under two IDs, which can give it two rows. IDs for the new experience begin with `chan_` and are named through Get Project Usage, while `claude_proj_` IDs are named through Get Chat Project Usage. Both are Claude Enterprise Analytics API endpoints.

The table should allow more than one `claude_project_id` per project, and a full figure for the project has to take both rows into account. Grouping by project is in beta, for Claude Enterprise organizations with access to project tags.